**What does the API do with an unanswered tool call before a fallback block?**

*Experienced with tool use, new to Resumable Messages. The refusing model emitted a complete tool call, then another model took over. That call now sits in the assistant message with no result. How is it treated?*

The Claude API skips it. With Resumable Messages (beta, header `resumption-2026-10-08`), each tool call that has no result and comes before a `fallback` block in the same `assistant` message is skipped. The `fallback` block marks where another model took over the refused turn. All of those conditions define a skipped call: no result, positioned before the block, and in the same message. Leave the call in `messages`, since complete blocks go back as received, and don't run it.